**Looking up the object name for a toolset or helper tool in the beta Claude Messages API**

For tool search, a request to `POST /v1/messages` picks between a regex variant and a BM25 variant, both dated 20251119: `BetaToolSearchToolRegex20251119` and `BetaToolSearchToolBM25_20251119`. Browser and computer toolsets share the date 20260801 and are named `BetaBrowserToolset20260801` and `BetaComputerToolset20260801`. An MCP toolset is given as `BetaMCPToolset`. The advisor tool is `BetaAdvisorTool20260301`, and the wait tool is `BetaWaitTool20261101`. Every one of these goes in the `tools` array of the request body.